**Q: Swapping only the model name for one Claude Managed Agents session leaves the agent's geo setting alone, right? I never mention geo in the request.**

It doesn't. The geo pin, `inference_geo`, sits inside the agent's `model` object, and a `model` override in `agent_with_overrides` (the session form that replaces agent settings for one session) replaces that whole object. This Python call therefore drops the pin:

```python
session = client.beta.sessions.create(
    agent={"type": "agent_with_overrides", "id": agent.id, "model": "claude-opus-5-6"},
    environment_id=environment_id,
)
```

The session follows the workspace's default inference geo instead. To keep a pin, pass `model` as an object that includes `inference_geo`, or omit `model` so that the session inherits the agent's value. The stored agent keeps its pin either way, because overrides affect only that session.